**Q: If I lower effort for one message in a long Claude API conversation, do I lose my prompt cache?**

A per-message effort change kept the whole cache in Anthropic's October 20, 2026 Messages API test. It ran on Claude Fable 5.1, Claude Opus 5.5, Claude Sonnet 5.5, and Claude Haiku 5.5, with no tools and adaptive thinking. The cached conversation held about 101,000 tokens, including a 20,000-token system prompt, and used the 5-minute cache, a breakpoint on the system prompt, and automatic caching. The request with the per-message change read all 101,000 tokens from the cache and wrote none, which matches a request with no change at all. Changing effort at the top level of the request gave a different result: 81,000 tokens were rewritten.